Daniel, a structural biologist, treats AI as a one-shot tool. He asks once, and if the answer is mediocre he discards it and does the task himself. Yet he would never reject a junior colleague's first attempt without comment.

Lesson 15 of the Claude Academy course AI Fluency for Scientists (beta) targets this habit. Titled "Treat the first output as a draft", the 5-minute lesson teaches that iteration, meaning improving a result through rounds of feedback, is a key AI fluency skill. Daniel should assume that the first output from an AI such as Claude is a draft and respond to it as he would to a colleague's.

The exercise has him practice on a list of five experiments with three kinds of feedback: vague, specific, and from the perspective of an expert in another field.